"Can members sign in?" and "Do the server's tools respond?" are different questions for an MCP server that Claude reaches through a Claude Enterprise MCP tunnel, and each has its own test. The sign-in question is answered by connecting the connector in claude.ai, from a device that can reach the authorization endpoint, and completing OAuth. The tools question is answered by testing the tunnel with a tool call. Running both tests verifies OAuth sign-in and the MCP server's tools.